**`systemPrompt` and `mcpServers`**

`systemPrompt` and `mcpServers` are two of the options that the Claude Agent SDK's `query` function accepts in addition to `allowedTools` and `permissionMode`, and further options exist beyond these four. They are fields of the same `options` object that configures the agent. `systemPrompt` gives Claude a custom system prompt, as this TypeScript fragment shows:

```typescript
options: {
  allowedTools: ["Read", "Glob"],
  permissionMode: "acceptEdits",
  systemPrompt: "You are a senior Python developer. Always follow PEP 8 style guidelines."
}
```